**Q: For one turn I want a plain prose answer from my Claude API agent, with no tool calls. I have to strip `tools` from the request for that, right?**

You can leave them in. Pass `tool_choice={"type": "none"}` together with `tools`, and Claude answers in prose instead of calling a tool. The tool definitions stay in the cached prompt prefix, the already-processed content that prompt caching reuses only while it is unchanged. In the Python SDK, with your own `MODEL`, `SYSTEM_PROMPT`, `TOOLS` and `messages`:

```python
r = client.messages.create(
    model=MODEL,
    max_tokens=512,
    system=SYSTEM_PROMPT,
    tools=TOOLS,
    tool_choice={"type": "none"},
    messages=messages,
    cache_control={"type": "ephemeral"},
)
```

The top-level `cache_control` argument turns on auto caching for the request.